Teams building their first multi-agent system have several coordination patterns to choose from, and Anthropic names agent swarms, capability-based systems and message bus architectures among them. The good starting point, in Anthropic's view, is a hierarchy with a straightforward coordination model, in which one lead agent creates and directs specialized subagents, each assigned a specific subtask. This is the orchestrator-subagent pattern, the focus of Anthropic's January 23, 2026 article "Building multi-agent systems: When and how to use them."